**Q: I've never used one of these diff review playgrounds. If Claude builds one for me, what do I see, and what happens to the notes I type?**

A playground built from the diff review template of the playground skill (in the playground plugin of anthropics/claude-plugins-official) is a single HTML file that displays git diffs with syntax highlighting. You click a line of the diff to add a comment on it. Those comments then become part of a generated prompt for code review feedback. As with other playgrounds from the plugin, the generated prompt has a copy button, and the intended last step is to copy that prompt back into Claude.